`ANTHROPIC_WORKSPACE_ID` can be set and still send nothing: when the Anthropic C# SDK authenticates with an API key, no header results from it. A workspace id that should travel with Claude API requests can be supplied explicitly instead, as the `anthropic-workspace-id` entry of `ClientOptions.ExtraHeaders`, which the client sends on every request.

```csharp
using System.Collections.Generic;
using Anthropic;
using Anthropic.Core;

AnthropicClient client = new(new ClientOptions
{
    ExtraHeaders = new Dictionary<string, string> { ["anthropic-workspace-id"] = "wrkspc_..." },
});
```